Claude Fable 5.2 and Claude Fable 5.1 split their prompt cache choice by pause length. Pauses that last minutes favor the 5-minute cache refreshed by keep-alive requests. Pauses running toward an hour, with few going over, favor the 1-hour duration. On Fable 5.2, keep-alive cost about 4.5% to 19% less, both with 10% of turns paused and with a 6-minute pause ahead of every turn. The 1-hour cache came out ahead only with 45-minute pauses before every turn, by about $0.12 USD on a session of 5 bug reports.